The context string that `retrieve_level_two` assembles from each chunk's heading, text and summary is not the one used to generate Level 2 answers in the Claude Cookbook's RAG (retrieval augmented generation) guide, dated July 2, 2024. The answering code, as it stands, calls a different function, `retrieve_base(query, db)`. It then requests the answer with the `anthropic` Python library through `client.messages.create(model="claude-haiku-5-5", max_tokens=2500, messages=[{"role": "user", "content": prompt}])`. Both calls are found in the function `answer_query_level_two(query, db)`.